**Decision guide: does this run need a Managed Agents session budget?**

A session budget in Claude Managed Agents (beta header `managed-agents-2026-04-01`) is an enforced spend cap that is set when a session is created. It measures token cost at public list prices and pauses the session with stop reason `budget_reached` once the cap is reached. These questions help decide where it applies.

**Is a person watching the session?** If nobody is, set a budget. Running without a human observer is the condition that the feature is meant for.

**What starts and shapes the run?**
- A cron schedule launches the deployment: set a budget.
- An incoming webhook triggers the agent: set a budget.
- A coordinator in a long multiagent job fans out according to the data: set a budget.

**What do you need to bound?** For the cost of one run, a session budget is the right control. For the spend of a whole organization, a workspace, or a day of traffic, it is the wrong one, because it sees only its own session. A hundred budgeted sessions have a hundred separate caps, and no budget among them limits their sum.

**Do you already have spend limits at the organization or workspace level?** Keep them. A session budget composes with those limits and does not replace them.

**Who reacts when the cap is hit?** Give that job to a supervisor process subscribed to the `session.budget_reached` webhook. One notification arrives when a session hits its cap, with the session identified in the payload. The supervisor then picks between raising the cap through `sessions.update` and leaving the session paused, where its files, tool state and conversation remain intact.